# Worked example: reloading plugins without losing the prompt cache (TypeScript Agent SDK)

An app built on the TypeScript Agent SDK has a long conversation running and wants to reload its plugins, unless doing so would invalidate the conversation's prompt cache. The `holdOnCacheImpact` option of `reloadPlugins()` covers this case. Claude Code runs the same check that the interactive `/reload-plugins` command makes before warning about cache cost, and it holds a reload that would invalidate the cache.

```typescript
// q is the Query object that query() returned
const result = await q.reloadPlugins({ holdOnCacheImpact: true });

if (result.held === true) {
  console.log(result.cache_impact);
}
```

The option needs Agent SDK v0.3.268 or later. A Claude Code executable older than v2.1.268, for instance one set through `pathToClaudeCodeExecutable`, ignores it and applies the reload.

Three outcomes are possible:

- **`held: true`**: nothing was applied, and the collection fields such as `commands` and `agents` describe the session as it still is.
- **`held: false`**: the check found no cache impact, so the reload went through.
- **No `held` field**: since this call passed the option, the executable is older than v2.1.268 and applied the reload. The field is also missing whenever the option isn't passed.

Suppose `held` is `true`. Only in that case does `cache_impact` exist. Its `mcp_servers_added` and `mcp_servers_removed` arrays list the plugin MCP servers that the reload would register or drop, as scoped `plugin:<plugin>:<server>` names. Plugin authors write those names, so the app validates them before showing them. `lsp_tool_change` is `"adds"`, `"may-add"`, `"removes"` or `"may-remove"` for the LSP tool, or `null` when the reload would do neither. A `may-` value means the check couldn't fully see the pending plugin set.

If the user accepts the cost, the app calls the method again without the option:

```typescript
await q.reloadPlugins();
```